The speaker lineup for a book festival's Zoom webinar has changed completely, and the program assistant wants to clear every speaker in one step before the new names go in. The developer who maintains the festival's tooling looks for a special bulk-removal permission.

The endpoint is "Remove all panelists". The Zoom plugin in Anthropic's knowledge-work-plugins repository lists it in a reference to granular scopes, the OAuth permission strings that go with each Zoom API endpoint. According to that reference, the endpoint has three scope variants:

```
webinar:delete:panelist
webinar:delete:panelist:admin
webinar:delete:panelist:master
```

The resource name is the singular `panelist`, even though the endpoint removes everyone on the panel. The reference gives the same three strings for "Remove a panelist", so the bulk removal and the single removal share their scopes.